A developer loading workspace history into a warehouse has started writing a separate table for every kind of event: storage, retention, membership, rate limits. Halfway through, he notices how much the columns repeat.

The repetition comes from a common shape. In results from the Claude Compliance API's `GET /v1/compliance/activities`, the workspace External Storage, data retention, member and rate limit activity objects all include an `actor` and a `workspace_id` string. They also share five optional fields: `type`, `id`, `created_at`, `organization_id` and `organization_uuid`.

One base table can therefore hold these seven fields, with type-specific ones such as `external_storage_id`, `user_id` or `model_group` stored alongside. The five optional columns should accept missing values, and `organization_id` and `organization_uuid` may also be null. The `actor` needs flexible handling, since it can be an `APIActor`, `UserActor`, `UnauthenticatedUserActor` or one of nine more kinds.